**I invited Claude to our private Slack channel, so it should be able to summarize that channel when I ask from a DM or another channel, right?**

No, membership doesn't give it that. Claude Tag (Claude in Slack) can read a private channel only from inside that channel. Even as a member, it can't read the channel from a DM or from any other channel. Ask for the summary in the private channel itself, and invite Claude there first with `/invite @Claude` if it hasn't joined yet. The invite lets Claude work within the private channel, and the channel stays unreadable from everywhere else.